Kenji, who maintains an open-source library, has written two pages of instructions for a dependency-checking helper in Claude Code. He worries that all that text will crowd his main conversation.

It won't, because of how Claude Code handles subagents, the isolated assistants defined in `.claude/agents/`. At session start only the subagent's name, description and tool list load. The body, where Kenji's two pages sit, never enters the parent conversation at all. When the work is needed, Claude calls the subagent through the Agent tool and passes it a prompt string. The subagent then runs in its own fresh context window. What returns to Kenji's main session is only the subagent's final message, often the aggregated result of many subtasks, plus metadata.